Bain & Company, Boston Consulting Group and Cognizant are Global Premier partners in the Claude Service partners directory. Bain & Company calls itself a global consultancy. Boston Consulting Group says it brings over 60 years of deep domain knowledge combined with applied AI shaped by its practitioners. Cognizant says it helps clients modernize technology, reimagine processes and transform experiences.